**What to have ready before writing Zoom browser video code**

Chrome, Firefox, Safari or Edge covers the browser requirement, but a modern browser is only one of three things needed up front. A developer also needs an SDK Key and Secret, along with Video SDK credentials obtained from marketplace.zoom.us, the Zoom Marketplace, which requires a sign-in. Together these make up the prerequisites that the partner-built Zoom plugin for Claude gives for the Zoom Video SDK for Web.